**Colored on one screen, plain on another**

Two colleagues compare screens while testing a Claude Code mod that shows program snippets. Marcus, in his terminal, sees keywords and strings in color. Lena, in the VS Code extension, sees the same snippet as bare text and suspects that something is broken.

Both results are expected from `Code`, the mod element that draws source text or a diff. It uses Claude Code's own syntax colors, and those colors come from the user's theme. In the VS Code extension, `Code` shows its `source` as plain text: no colors, no line numbers and no diff shading.

```javascript
Code({
  language: 'javascript',
  startLine: 1,
  source: "const name = 'mods'\nconsole.log('hello ' + name)",
})
```

With this JavaScript, Marcus gets two numbered, colored lines, and Lena gets the two lines unstyled.